Dozens of finished-project channels clutter the Zoom Team Chat sidebar at the engineering firm where Mei works. She is building a cleanup tool that looks at what has happened in each channel and then acts on the stale ones, and no endpoint name in the Chat Channels table contains the word "archive."

In the granular OAuth scopes reference of the partner-built Zoom plugin for Claude (anthropics/knowledge-work-plugins), which lists each Zoom endpoint's permission strings, the word appears in a scope instead. The endpoint "Perform operations on channels" uses `team_chat:update:archive_channels` or `team_chat:update:archive_channels:admin`.

For the review step, "List channel activity logs" uses only `team_chat:read:list_channel_activity_logs:admin`, with no unsuffixed form listed. Mei's tool therefore needs the admin scope to read activity logs, and either form of the `archive_channels` update scope to perform operations on channels.